A design tool that exports dozens of large mockups in one call may not get all of them through to Claude. Too many images, or images that are too large, can be left out of a Messages API response. Tiny icons, animated files and anything saved in a format other than JPEG, PNG, GIF or WebP run the same risk. These conditions belong to the image beta of the MCP connector, which reaches remote Model Context Protocol (MCP) servers and is turned on with `mcp-client-2026-11-21`.